**Layered architecture for Claude Code plugins**

Layered architecture is a plugin pattern that assigns each top-level directory a role. `commands/` is the user interface layer, `agents/` is the orchestration layer and `skills/` is the knowledge layer. The `lib/` directory is divided into `core/` for core business logic, `integrations/` for external services and `utils/` for helper functions. The plugin-structure skill in the plugin-dev plugin (anthropics/claude-plugins-official) recommends it for large Claude Code plugins (100+ files), multiple developers and clear separation of concerns.